**Q: Claude API: how do I see a Plugin's version history, and how do I fetch just one version?**

Two endpoints cover this. List Plugin Versions returns all of a Plugin's versions, ordered newest first:

```
GET /v1/organizations/plugins/{plugin_id}/versions
```

Get Plugin Version retrieves a single version, and it adds a `{version}` segment to the same path:

```
GET /v1/organizations/plugins/{plugin_id}/versions/{version}
```

The second endpoint can retrieve one version of the Plugin by its ID, or it can retrieve the Plugin's newest version. Use the list call when you want the whole history of a Plugin, and the single-version call when you already know which version you need or only care about the newest one.